**Restoring files to a checkpoint at the command line**

To put an agent's files back the way they were at an earlier prompt, using a shell and no SDK code, you need the session ID and the checkpoint UUID that you captured from the Claude Agent SDK response stream. A checkpoint is a prompt that starts a turn, identified by its user message's UUID. Set `CLAUDE_CODE_ENABLE_SDK_FILE_CHECKPOINTING` to `true`, resume the session, and name the checkpoint in the Claude Code CLI:

```bash
CLAUDE_CODE_ENABLE_SDK_FILE_CHECKPOINTING=true claude -p --resume <session-id> --rewind-files <checkpoint-uuid>
```

The `claude` executable comes from installing Claude Code.